**How do I tell Claude Code Action which cloud to use?**

Set a provider input under `with:` on the `anthropics/claude-code-action@v1` step. Claude Code Action has one input per cloud provider, each given the quoted value `"true"`:

- `use_bedrock: "true"` selects Amazon Bedrock
- `use_vertex: "true"` selects Google Vertex AI
- `use_foundry: "true"` selects Microsoft Foundry

A Vertex AI step, for instance, looks like this:

```yaml
- uses: anthropics/claude-code-action@v1
  with:
    use_vertex: "true"
    claude_args: |
      --model claude-4-0-sonnet@20250805
    # ... other inputs
```

The documented example for the default method, the direct Anthropic API, uses none of these three inputs and passes `anthropic_api_key` instead.